Priya, a platform engineer, keeps her company's Claude agent on US model processing with a small proxy and a runbook step that on-call staff are supposed to remember. She worries because neither piece sits inside the system that actually serves the requests.

Claude Managed Agents (beta header `managed-agents-2026-04-01`) lets her put the rule on the agent itself. The field `model.inference_geo` on the agent definition pins the geography that serves the agent's model requests, for example `"us"`. The pin is validated against the workspace's residency policy, which lists the geographies the workspace allows, and it is enforced on every turn of every session. The constraint therefore travels with the agent and holds even if the policy changes after the agent has shipped.

```python
model={"id": "claude-sonnet-5-5", "inference_geo": "us"}
```